Required sign-offs belong in an added sentence, not in a rewrite of the prompt's start. Consider a team whose agent must pause for approval before merging a branch: the team names that confirmation in a new sentence placed after the opening that says the user isn't watching. The opening itself keeps its exact wording, because it accounts for much of the effect. This is how to customize Claude Fable 5.1's autonomy block, the system prompt text that starts "You are operating autonomously."